**Five idle minutes are recoverable; thirty days are not**

Roughly 5 minutes without activity leaves Claude's sandbox restorable, since any Claude API request that sends its container ID within the 30-day window brings it back. That pause-and-restore mechanism of the code execution tool is called checkpointing. Reaching 30 days after creation is final: the container has expired and its ID is no longer usable. An application that needs the real deadline should count from the creation date, because `expires_at` in the response's `container` object rolls on a shorter horizon and never reports that cutoff.